**The five lines of the quickstart's `.env`**

`.env` lives next to `docker-compose.yml` and gives the self-hosted Claude Managed Agents Compose stack five variables. One heredoc writes them all. Skip the command if a `.env` from an earlier run exists, and keep that file instead. After creating a new one, replace `sk-ant-...` with your Claude API key in an editor.

```bash
(umask 077; set -C; cat > .env) <<EOF
CMA_PG_USER=cma_server
CMA_PG_PASSWORD=$(openssl rand -hex 32)
ANTHROPIC_API_KEY=sk-ant-...
CMA_SERVER__API_KEY=$(openssl rand -hex 32)
CMA_STORE__CREDENTIALS_ENCRYPTION_KEY=$(openssl rand -base64 32)
EOF
```